**We locked one setting down tighter than Anthropic recommends. Will the Security posture results in the Compliance API ding us for not matching?**

They won't. A current value stricter than the recommended value gives an automatic control the status `exceeds_baseline`, which is rated `passed`. A value equal to the recommendation gives `matches_profile`, also rated `passed`. The Security posture page shows both as Passed.

Deviating in the other direction does count against you. When the current value is looser than recommended, the status is `review`. The name sounds neutral, but it is rated `failed` and the page shows Failed.

Keep `review` separate from `review_due`. That similar-looking value is an attestation `state` meaning that an attestation's end date has come, and the two are not related.